When a vector search returns several chunks with a number beside each, the most relevant chunk can be the one with the smallest number rather than the largest. This holds whenever the number measures distance, because similarity rises as distance falls. The RAG (retrieval-augmented generation) example in Claude Academy's course "Building with the Claude API" scores its results this way, and the measure it reports is cosine distance.